Three department heads at a mid-sized insurer bring requests to Devon, the IT director, in the same week. The help desk wants faster answers for customers, human resources wants staff to ask questions of the employee handbook, and the finance team wants help analyzing its filings. Devon wonders whether these are three projects or one pattern.

All three match Retrieval Augmented Generation (RAG), the approach that lets Claude use an organization's own knowledge bases and documents. Anthropic's Claude Cookbook RAG guide, published July 2, 2024, reported that enterprises were increasingly building RAG applications to improve workflows in customer support, Q&A over internal company documents, and financial and legal analysis, among others. Devon's team can work through that guide's Python notebook, which builds a basic RAG system, evaluates it, and then improves it with summary indexing and re-ranking with Claude.